**Which package has the params classes for beta batches?**

*First week with Claude in Java. I searched the SDK for params classes starting with "Beta" to use with Message Batches and came up empty.*

Look in `com.anthropic.models.beta.messages.batches`. That package of the Claude Java SDK holds the `BatchCreateParams` and `BatchResultsParams` that pair with `client.beta().messages().batches()`, the client path for batches that need a beta feature. Your search missed them because these params classes have no `Beta` prefix; they are named just like their non-beta counterparts.

```java
import com.anthropic.models.beta.messages.batches.BatchCreateParams;
import com.anthropic.models.beta.messages.batches.BatchResultsParams;
```

The prefix shows up on the result classes instead, for example `BetaMessageBatch`.